**acceptEdits mode and workflow subagents**

`acceptEdits` is the permission mode in which subagents spawned by a Claude Code dynamic workflow run. A dynamic workflow is a JavaScript orchestration script that Claude writes and the runtime executes in the background (Claude Code v2.1.154 or later). Besides running in this mode, each subagent inherits the `allowed_tools` allowlist configured for the Agent SDK session. With the Python options below, the workflow's agents work with that same list of tools.

```python
ClaudeAgentOptions(
    allowed_tools=["Read", "Write", "Edit", "Glob", "Grep", "Workflow"],
)
```